Priya runs operations for a catering company. Her team has one catch-all channel for supplier orders, shift swaps, menu ideas and invoices, and she wants Claude to become really good at supplier orders.

With Claude Tag, the way to do that is to give supplier orders a channel of their own. When Claude is added to a channel, what it knows comes from that channel: the message history, the instructions and memory saved there, and the tools connected to it. A channel that holds one kind of work, together with the tools that fit that work, lets Claude learn the job well.

Priya creates an orders channel, connects the tools her team uses for ordering, adds Claude, and keeps shift swaps and menu talk elsewhere. That focus is what turns Claude into a specialist for the channel.